Why 47 for a timeout, and why 5 for retries? A Python script in an Agent Skill on Claude Platform that sets `TIMEOUT = 47` and `RETRIES = 5` answers neither question. An author who cannot name the right value leaves Claude with no evident way to work it out, so every configuration parameter should come with a documented justification. Unexplained values of this kind are called "voodoo constants", a term tied to Ousterhout's law.